Oleg's colleague wrote a document-processing skill that outperformed his own in a blind test. He would like to learn from it, but a comment such as "hers was better" gives him nothing to copy.

Step 5 of the Post-hoc Analyzer agent, part of the skill-creator plugin, determines what made the winner better. It considers four possibilities: clearer instructions that led to better behavior, better scripts or tools that produced better output, more comprehensive examples that guided edge cases, and better error handling guidance. The agent is told, "Be specific. Quote from skills/transcripts where relevant." The results go into the `winner_strengths` list of its JSON output. One sample entry in the template reads "Included validation script that caught formatting errors", which is the level of detail Oleg is after.